Suppose a bug sends a garden center's plant-care chatbot into a loop at midnight. The person on call wants to cut that one service off from Claude while the stock-reorder summarizer and the newsletter drafter, also on Azure, keep running.

Whether that is possible depends on how access was laid out. With Workload Identity Federation, each service's managed identity presents a Microsoft Entra token, and a federation rule determines whether it is exchanged for a Claude API access token. If a single rule authorizes all three identities, turning it off affects all three.

The layout to use is one rule per managed identity. Each rule's `match` block sets `claims.oid` to that identity's full object ID, along with `audience` and `claims.tid`. The garden center then has three rules, and the chatbot's access can be revoked through its own rule without touching the other two workloads.